# Worked example: planning a move from Claude Opus 5.5 to Claude Opus 5.6

A developer maintains a chat assistant that calls the Claude API directly and runs on Claude Opus 5.5. She wants it on Claude Opus 5.6 and splits the work into four steps.

**Learn the differences.** Her first stop is "What's new in Claude Opus 5.6". Anthropic describes the new model there in terms of changes from Claude Opus 5.5, which is the version she already runs.

**Edit the application.** For the code itself she follows Anthropic's Claude Opus 5.6 migration guide, whose subject is what to change in your code.

**Review the prompts.** Her Claude Opus 5.5 prompts stay in place, and she edits one only where she sees a behavior that the "Prompting Claude Opus 5.6" guide describes. Claude Code can make those updates for her with this command:

```text
/claude-api update my prompts for claude-opus-5-6 using https://platform.claude.com/docs/en/build-with-claude/prompt-engineering/prompting-claude-opus-5-6. Only fix behavior that I confirm.
```

Suppose she finds the replies of Claude Opus 5.6 hard to follow, and her system prompt contains an old rule telling the model to drop grammar for brevity. She removes that rule, since in Anthropic's testing Claude Opus 5.6 wrote more naturally without such rules.

**Roll out the prompt edit.** The revised system prompt goes into new conversations only. Editing a system prompt mid-conversation can fail the prefix check and return a 400 error. When a conversation has already started and needs new instructions, she adds them in a new message instead.